**Claude Code only suggests changes, and I still have to edit the files and run everything myself, right?**

No. Claude Code, Anthropic's agentic coding product, can make the changes itself. Anthropic's coding solutions page describes it this way: "Claude Code brings Fable 5.1 to your terminal, with deep codebase awareness and the ability to edit files and run commands directly in your environment." Three points sit in that sentence. The model is Fable 5.1, and you reach it from the terminal. It has deep awareness of your codebase, according to Anthropic. And it acts directly in your own development environment, both editing files and running commands there.